Client code that follows a grade-and-revise loop should leave the event stream once the grading verdict is final and stay on it through `needs_revision`. For Outcomes in the Claude Managed Agents beta, where a grader agent evaluates a writer agent's artifact against a rubric, four results are final. A membership test handles all of them: on every `span.outcome_evaluation_end` event, the Python code compares `ev.result` with a set named `TERMINAL`.

```python
BETAS = ["managed-agents-2026-04-01"]
TERMINAL = {"satisfied", "max_iterations_reached", "failed", "interrupted"}
res, iters = None, 0

with client.beta.sessions.events.stream(session.id, betas=BETAS) as stream:
    for ev in stream:
        if ev.type == "span.outcome_evaluation_end":
            res = ev.result
            iters += 1
            if res in TERMINAL:
                break
print(res, iters)
```